# Which Google Cloud request shape to use for the Messages API

Claude's beta Create a Message endpoint (Messages API) can be reached on Google Cloud in two ways, called Anthropic managed and Google managed. The option that you use decides the URL, the place where the model is named and the place where the API version goes.

**If you use Google Cloud, Anthropic managed,** send the request to `claude.googleapis.com`. The path holds both your Google Cloud project and your workspace ID:

```
https://claude.googleapis.com/v1/projects/$ANTHROPIC_GOOGLE_CLOUD_PROJECT/locations/global/workspaces/$ANTHROPIC_GOOGLE_CLOUD_WORKSPACE_ID/invoke/v1/messages
```

The version and the model go where the direct Claude API puts them. Anthropic's sample sends the header `anthropic-version: 2026-10-21` and writes `"model": "claude-opus-5-5"` in the JSON body.

**If you use Google Cloud, Google managed,** send the request to `aiplatform.googleapis.com`. The model ID sits in the URL, directly before `:rawPredict`:

```
https://aiplatform.googleapis.com/v1/projects/$ANTHROPIC_VERTEX_PROJECT_ID/locations/global/publishers/anthropic/models/claude-opus-5-5:rawPredict
```

In this sample the body has no `model` field. The API version moves into the body as `"anthropic_version": "2026-10-21"`, spelled with an underscore, and no `anthropic-version` header is sent.

**With either option,** authentication is the same in the samples. A bearer token comes from gcloud application default credentials:

```bash
-H "Authorization: Bearer $(gcloud auth application-default print-access-token)"
```

| | Anthropic managed | Google managed |
|---|---|---|
| Host | `claude.googleapis.com` | `aiplatform.googleapis.com` |
| Workspace ID in the path | Yes | No |
| Model | Body field `model` | URL, before `:rawPredict` |
| API version | Header `anthropic-version` | Body field `anthropic_version` |